**Confirming that spawned helpers are running in the background**

Spawning does not block the lead in the Claude Cookbook's async subagents recipe (June 2026, Python SDK and asyncio): `create_subagents` comes back at once, and the helpers keep working in parallel with the lead. The lead is therefore free to check on them before any report arrives. The recipe's sample output, produced with the model set to `claude-opus-4-8`, shows this check as the lead's second call, listing helper1, helper2 and helper3 each as `active`. The call that produced the list was `get_status({})`.